Re-attesting, meaning attesting once more to a control on the Security posture page in claude.ai, affects the two stored parts of the attestation unevenly. The fields, which include the value, the time and the attesting account, are replaced. The comment, which is the written answer saved earlier, has three possible outcomes: kept, replaced, or deleted. These effects hold only when the page accepts the save, since it can refuse one.